# Symptom and fix: a Java tool schema that looks wrong

These entries apply to tools defined as classes in the Anthropic Java SDK and added with `addTool(Class<T>)` on the beta `MessageCreateParams` builder. The SDK generates each tool's JSON schema from its class, and five annotations adjust the result: `@JsonClassDescription`, `@JsonTypeName`, `@JsonPropertyDescription`, `@JsonIgnore` and `@JsonProperty`.

**Symptom: dispatch code compares `toolUseBlock.name()` with `"weather"` and never matches.**
The class is called `GetWeather`, so the default tool name is `get_weather`: the simple class name converted to snake case. Either compare against that name, or override it with `@JsonTypeName("weather")` on the class.

**Symptom: nothing in the schema says when to use the tool.**
Place `@JsonClassDescription` on the class. Its text should cover when the tool applies and how to use it.

**Symptom: the schema lists a parameter that is only internal state.**
A `public` field or getter method has ended up among the tool's parameters. Mark that member with `@JsonIgnore` to exclude it. The member can stay `public` for the rest of the program.

All three fixes together:

```java
@JsonTypeName("weather")
@JsonClassDescription("Get the weather in a given location")
static class GetWeather {

    @JsonPropertyDescription("The city and state, e.g. San Francisco, CA")
    public String location;

    @JsonIgnore
    public String cachedReading;
}
```

The resulting tool is named `weather`, has a description, and takes `location` as a described parameter, while `cachedReading` stays out of the schema. The fifth annotation, `@JsonProperty`, addresses the reverse problem of a non-`public` member that should be included.